Two sources can supply `cost_usd` in a `/claude-api hillclimb` run on a Claude-powered app. When the full report viewer is on disk, the viewer derives the value. When it is not, the model running the loop computes it from each result row's `model` × `usage`, meaning the model named on that row and the usage recorded for it. Whichever path applies, the value feeds the same two columns of the per-round status table: `$/run` and `spend`.